Priya leads a small platform team at a logistics company. Over several months her engineers have set up a handful of AI agents, and she wants to know whether their configuration can live in the repository with everything else. A colleague mentions that the command-line tool gained this ability at some point, and Priya needs to know which release.

The release is version 1.30.0 of the ant CLI. On September 3, 2026, Anthropic announced in its changelog that this version added the `ant apply` command, under the title "Manage agents as code with ant apply." Managing agents as code means that the agents are described in files in the repository. Priya's team writes those files, runs the command, and approves the plan that it prints:

```
ant apply
```

She notes 1.30.0 as the version in which the command arrived.